The `claude` command must be version 2.1.336 or later for a developer to sign in from Claude Code to an organization managed in the Enterprise Admin Console. Two setups raise that minimum. In-app Google sign-in needs 2.1.340 or later, and in-app Workforce Identity or Entra ID sign-in needs 2.1.345 or later. When an update stops at an earlier version, the developer switches to the latest release channel. Anyone who uses the Claude Code VS Code extension updates the extension too.